**Q: I found a Whiteboard file in the Zoom plugin for Claude. What is it, and where does its list of endpoints come from?**

That file is `skills/rest-api/references/whiteboard.md` in the Zoom plugin, a partner-built Claude plugin kept under `partner-built/zoom-plugin` in Anthropic's knowledge-work-plugins GitHub repository. It belongs to the plugin's rest-api skill and serves as an endpoint inventory for the Zoom Whiteboard API, listing each operation's HTTP method, path, summary and operation ID.

The methods and paths are generated from the `paths` object of the official Zoom API Hub OpenAPI document for Whiteboard, which the file describes itself as mirroring. That OpenAPI JSON is published at https://developers.zoom.us/api-hub/whiteboard/methods/endpoints.json.